# Worked example: reading a Claude API action URL response

An application wants one of its end customers to reach the Verification Portal and enroll in a program. It calls the Claude API's Create Action URL endpoint, `POST /v1/user_profiles/{user_profile_id}/action_urls`, which exists to create such links. The path holds the customer's user profile ID, a string beginning with `uprof_`, and the body is `{"action": {"type": "enroll_end_user"}}`. The API answers with status 200:

```json
{
  "expires_at": "2026-03-15T10:15:00Z",
  "type": "user_profile_action_url",
  "url": "https://platform.claude.com/user-profiles/enrollment/M3J0bGJxZ2ppMnptbnB1"
}
```

**What does the application give the customer?** It gives the string in `url`, here `https://platform.claude.com/user-profiles/enrollment/M3J0bGJxZ2ppMnptbnB1`. That field is the link meant for the person who takes the action.

**How long does the link last?** The `expires_at` field answers this with a date-time in RFC 3339 format. In this response the value is `2026-03-15T10:15:00Z`, so the URL stops working at 10:15 UTC on March 15, 2026. An application should read the deadline from each response it receives.

**What if the customer forwards the link at 10:00 UTC that day?** The recipient can open it, because the deadline has not passed and the URL opens for whoever holds it up to `expires_at`.

**What if the customer first tries it at 10:30 UTC?** By then the URL no longer works, since the expiry time is fifteen minutes in the past.